**Decision guide: which response helper to use in the Anthropic Python SDK**

After a Claude API call returns, Python code usually needs an identifier for the request, a serialized copy of the reply, or the HTTP headers. The `anthropic` package offers a separate helper for each.

*You need to report a failure to Anthropic.* Log `message._request_id`. The SDK puts this property on every response object and fills it from the `request-id` response header; a typical value is `req_018EeWyXxfu5pfWkrYcMdjWG`. A leading underscore normally marks a Python name as private, but `_request_id` is public and application code may rely on it.

*You need the reply as JSON.* Call `message.to_json()`. The `Message` that `client.messages.create(...)` returns is a Pydantic model, and this method serializes it.

*You need ordinary Python data.* Call `message.to_dict()` for a plain dict.

*You need raw headers or other response metadata.* Send the request through `.with_raw_response`. The result exposes `headers`, and its `parse()` method yields the `Message` that a plain `client.messages.create()` call would have produced.

```python
import anthropic

client = anthropic.Anthropic()

raw = client.messages.with_raw_response.create(
    model="claude-opus-5-6",
    max_tokens=1024,
    messages=[{"role": "user", "content": "Hello"}],
)
print(raw.headers.get("request-id"))
message = raw.parse()
print(message.to_json())
```

| Need | Helper |
|---|---|
| ID for a failure report | `message._request_id` |
| JSON | `message.to_json()` |
| Plain dict | `message.to_dict()` |
| Headers and metadata | `client.messages.with_raw_response.create(...)` |
| `Message` from a raw result | `raw.parse()` |

When the request ID is the only header of interest, the raw route is unnecessary, since `_request_id` already carries that value.